**I assumed that with `max_tokens: 0` Claude's API just ignores any output-related options I leave in. True?**

No, some of them cause a rejection. A `max_tokens: 0` request pre-warms the prompt cache: it writes the cache and generates nothing. The Claude API answers it with an `invalid_request_error` when any of these is set:

- `stream: true`
- `thinking.type: "enabled"`, which is extended thinking
- `output_config.format`, which is structured outputs
- `tool_choice` of `{"type": "tool", ...}` or `{"type": "any"}`

All four imply output, and a zero-token budget cannot produce any. Be careful about simply deleting the thinking setting to get past the error. The thinking configuration is rendered into the prompt, so a pre-warm that differs from your follow-up requests can write an entry that real traffic never hits.